**How to stop a `navigate` call in Python**

To keep your driver from opening a URL, your policy function must raise; a policy that finishes without returning anything lets the navigation proceed. The text you raise with is what Claude reads, so state the reason. In Anthropic's Python SDK the exception is `ToolError` from `anthropic.tools`, and the TypeScript SDK has you throw its `ToolError`. The browser toolset is in beta. This sketch refuses everything except a blank page, with `MyBrowser` as your toolset subclass and `backend` as its browser controller:

```python
from anthropic.tools import ToolError
from anthropic.tools.browser import BetaURLContext

def url_policy(context: BetaURLContext, url: str) -> None:
    if url.lower() != "about:blank":
        raise ToolError(f"blocked: {url} is not on an allowed host")

browser = MyBrowser(backend, url_policy=url_policy)
```